Asking a compliance question and getting an instant, auditable answer drawn from across a whole toolchain is the use that the Claude marketplace describes for one of its listings. According to that page, this works by giving AI tools direct access to the user's unified compliance data. The product the page credits with providing this access is Ketryx MCP, listed on claude.com under the name Ketryx.